Hard-coding rule and service account IDs ties a build to a single environment. A production workload on Workload Identity Federation for the Claude API avoids this by having each environment inject `ANTHROPIC_IDENTITY_TOKEN_FILE`, `ANTHROPIC_WORKSPACE_ID`, `ANTHROPIC_SERVICE_ACCOUNT_ID`, `ANTHROPIC_ORGANIZATION_ID` and `ANTHROPIC_FEDERATION_RULE_ID` into one shared container image. The SDK finds credentials in environment variables or the active profile when the constructor receives nothing. This recommended pattern is the zero-argument Anthropic SDK client, shown here in Python:

```python
from anthropic import Anthropic

client = Anthropic()
message = client.messages.create(
    model="claude-opus-5-6",
    max_tokens=1024,
    messages=[{"role": "user", "content": "Hello, Claude"}],
)
```